Where the files live decides how they should reach an agent on a self-hosted Claude Managed Agents server. Loose files that belong to no repository are handled by moving data in and out of the session. Code under Git calls for a Git repository when you want the agent to answer questions about it or review it, or when the agent's edits should land on a branch so teammates can look them over.